**`$.wasm.compile` in the Claude Code mods API**

`$.wasm.compile` belongs to the mods API, the `$` argument of a Claude Code mod's hooks. It turns a file of up to 64 MiB into a module, which the mod then passes to `WebAssembly.instantiate`. The path must be written as a string literal, and it is relative to the file that makes the call. The method requires Claude Code v2.1.326 or later.

```javascript
// Inside a hook
const compiled = await $.wasm.compile('./engine.wasm')
const instance = await WebAssembly.instantiate(compiled)
```